**Comparison: `scripts/` and `references/` in a Skill**

The skill-creator skill in Anthropic's financial-services repository describes every skill as a required SKILL.md file plus optional bundled resources in three folders: `scripts/`, `references/` and `assets/`. The last holds files used in output, such as templates, icons and fonts. The first two are compared here, as the guide presents them.

| | `scripts/` | `references/` |
|---|---|---|
| Contents | Executable code (Python, Bash, etc.) | Documentation loaded into context as needed |
| When to include | The same code is being rewritten repeatedly, or deterministic reliability is needed | Claude should consult the documentation while working |
| Examples | `scripts/rotate_pdf.py` | `references/finance.md`, `references/api_docs.md` |
| Benefits | Token efficient, deterministic, may be executed without loading into context | Keeps SKILL.md lean; loaded only when Claude determines it is needed |
| Caveat or tip | Claude may still need to read a script for patching or environment-specific adjustments | For large files (over 10k words), include grep search patterns in SKILL.md |

The use cases named for references are database schemas, API documentation, domain knowledge, company policies and detailed workflow guides.

Both folders spare the context window, in different ways: a script can run without being loaded, while a reference file enters context only on demand. That matters under the guide's "Concise is Key" principle, which calls the context window a public good. A skill shares that window with the system prompt, the conversation history, other skills' metadata and the actual user request.